**Q: If I run the feed check twice in one day, does the second run wipe out the morning's digest file?**

No. When a file already exists at the path for that day, the reg-feed-watcher skill in Anthropic's claude-for-legal regulatory-legal plugin appends a new section with a timestamped subheader instead of overwriting. The skill does this because one day may see multiple runs, such as a morning digest and an ad-hoc check. What goes on disk has the same content and format as the chat output, written as Markdown, and it includes the work-product header, the source tags on each item and the footer telling readers to verify citations.